Lena moved her session to a bigger model to untangle a concurrency bug, then noticed that the helper running her test suite had moved up too. She wanted that routine job to stay on something small.

In Claude Code, subagents are the helpers to which Claude delegates work such as research or test runs. Some of them inherit the main conversation's model. Claude Code resolves their model from the one the session is using when Claude starts them, so a switch with `/model` reaches them as well. After this command, work that Claude later delegates to an inheriting subagent runs on Opus:

```text
/model opus
```

That helps when she wants delegated research on Opus: she switches before Claude delegates. To keep a custom subagent on a smaller model, she sets `model` in that subagent's definition.